After a 404 `not_found_error` on a model ID, a developer needs to know which models the organization is actually able to call. The error will not say whether the requested model exists. The Claude API answers the practical question, which models are usable by this organization, through a separate request:

```http
GET /v1/models
```